**Q: I upgraded the Anthropic TypeScript SDK, and my `client.beta.files` calls now come back in a different shape. Don't the beta namespaces always send their dated beta headers?**

They stopped doing that in version 0.122.0 (2026-08-27). That release made `client.beta.files` and `client.beta.skills` drop the `files-api-2025-04-14` and `skills-2025-10-02` headers. The two beta namespaces began returning the same shapes as the generally available (GA) namespaces `client.files` and `client.skills`, and their type names carry a `Beta` prefix.

The API itself still honors the old headers: a raw HTTP request that sends `files-api-2025-04-14` or `skills-2025-10-02` keeps receiving the beta shapes. A hand-built request with one of those headers and an SDK call through the beta namespace can therefore return different shapes.